Marisol, a data engineer, opens Claude Code on her work laptop and the session starts normally. Then Claude tries to run her test suite and is refused, and the same happens with the next shell command. She had expected her company's policy to stop the program from launching if isolation was broken.

Her company deploys these Claude Code settings:

```json
{
  "sandbox": {
    "enabled": true,
    "failIfUnavailable": true
  }
}
```

With `sandbox.failIfUnavailable` set to `true`, the exit at startup is tied to one check, which covers platform support and dependencies. A sandbox can pass that check and still fail to initialize afterward. In that case the session runs, and Claude Code refuses each sandboxed command. Marisol's symptom matches this second case: her platform and dependencies were accepted, the sandbox then didn't come up, and Claude Code refused the commands.